**My Claude Tag Bundle's repo list is well under 1000 entries, yet I get `repository_limit_exceeded`. Isn't 1000 the only limit?**

No, the code covers more than list length. The Claude Tag API (beta, available to Claude Enterprise organizations) returns `repository_limit_exceeded` with status `400` in two kinds of cases, and the message tells you which:

- A list to which the update adds an entry would hold more than 1000 entries.
- The Bundle would hold access in more GitHub accounts, or to more repositories in one account, than a Bundle can.

With a short list, expect the second message. Either way, send a list that's within the repository limits. The message for the 1000-entry case also points out that an `owner/*` entry in `repositories`, the write access list, grants a whole GitHub organization.